A family business runs both a bakery and a catering arm, each with its own Claude workspace. One C# program writes menu text for both, and at present it repeats all the client setup code twice.

With the Anthropic C# SDK, one setup is enough. The first `AnthropicClient` names the bakery's workspace in the `anthropic-workspace-id` header through `ClientOptions.ExtraHeaders`, which is sent on every request. `WithOptions` then derives a copy with the other id, and catering calls use `Messages.Create` on that copy. The first client stays as it was.

```csharp
AnthropicClient bakery = new(new ClientOptions
{
    ExtraHeaders = new Dictionary<string, string> { ["anthropic-workspace-id"] = "wrkspc_..." },
});

var catering = bakery.WithOptions(options => options with
{
    ExtraHeaders = new Dictionary<string, string> { ["anthropic-workspace-id"] = "wrkspc_other" },
});

var message = await catering.Messages.Create(new MessageCreateParams
{
    Model = "claude-opus-5-6",
    MaxTokens = 1024,
    Messages = [new UserMessageParam { Content = "Describe our lemon tart for a buffet card." }],
});
```

The file imports `Anthropic`, `Anthropic.Core` and `Anthropic.Models.Messages`.